Organization developers and organization admins on Claude Platform are the people who can create a personal Developer API key scoped to the organization, meaning a key that acts as its owner and works in several workspaces. The same two roles can create keys in the default workspace as well, both personal keys and legacy workspace keys. That is possible because the default workspace has no member list.